Advertisers who need the same creative in every placement size can start from one image and end with a matched ad set that includes their copy and logo. This export is one of the capabilities claimed in the Claude marketplace listing for a plugin that finishes images users already have. The plugin is called ZSky.